**I assumed streaming from Claude needs its own header set. What do I add to my cURL flags?**

No flags or headers change. Streaming and non-streaming calls to the Claude Messages API share the endpoint `https://api.anthropic.com/v1/messages`, pass their JSON with `-d`, and send an identical trio of headers: the content type, the API key and the API version. The request for a stream lives inside the body, as `"stream": true`:

```bash
curl https://api.anthropic.com/v1/messages \
  -H "Content-Type: application/json" \
  -H "x-api-key: $ANTHROPIC_API_KEY" \
  -H "anthropic-version: 2026-10-21" \
  -d '{
    "model": "claude-opus-5-6",
    "max_tokens": 64000,
    "stream": true,
    "messages": [{"role": "user", "content": "Write a haiku"}]
  }'
```

Remove the `"stream": true` line and the same URL and headers return a single JSON response.